**How does traffic get out of a Claude Tag sandbox? One exit or several?**

In an Anthropic-hosted environment there are two exits. Most outbound requests from a Claude Tag channel session leave through Agent Proxy, the network layer that sits between the session's sandbox and any external host. The exception is GitHub: GitHub API requests and git operations go through a separate GitHub proxy instead of Agent Proxy. So a call to a data warehouse or a monitoring tool passes through Agent Proxy, while a git push takes the GitHub proxy. On either route, requests reach your systems under the agent's own accounts. Self-hosted environments are set up differently, with sessions running on runners inside your network.